**Conflicting custom role default models on Claude Enterprise**

A custom role default model is the Claude model that new conversations start on for members assigned to that role in a Claude Enterprise organization. A member whose role is set to "Custom" may belong to several groups, and those groups' custom roles may name different defaults. Claude resolves the conflict by picking the most capable model. Model family (Haiku, Sonnet, Opus) is compared first, and the more capable family takes precedence. Release date is compared second, so between two models in the same family, the newer one becomes the default.